**Spreadsheet-generating agent on a self-hosted server: is the built-in `xlsx` skill just gone?** *It worked by name on hosted Claude Managed Agents.*

The prebuilt version is unavailable, but you can supply the skill yourself. A self-hosted Claude Managed Agents server refuses any agent that names one of the four prebuilt skills: `docx`, `pdf`, `pptx`, or `xlsx`.

The source for these skills is published at https://github.com/anthropics/skills. Take the source of the one you need, upload it to your server as a custom skill, and change the agent so that it uses that custom skill in place of the prebuilt name. Follow the same steps for any of the other three.